Two requests landed on Malik's desk at a game studio in the same morning. The technical director wants a picture of how much cleanup the main codebase needs, and the security lead wants to know whether the studio's repositories contain known security flaws.

The AWS Transform plugin, listed in the Claude plugin marketplace, has an example prompt for each. Asking Claude to "assess this codebase for tech debt" runs continuous modernization analysis, the plugin's scan of repositories for tech debt, security vulnerabilities, and upgrade opportunities. Asking Claude to "find security vulnerabilities in my repos" scans for CVEs (publicly catalogued vulnerabilities) and security issues.

Malik uses the tech debt prompt for the director's question and the vulnerabilities prompt for the security lead's.